AI Fluency for pK-12 Train the Trainer is a course on Claude Academy that prepares educators to facilitate an AI fluency session for their own colleagues. It picks up where the main course, AI Fluency for pK-12 Educators, leaves off. That earlier course builds a teacher's personal foundation for using AI well, and the Train the Trainer course turns the same foundation outward, moving the participant from the role of learner to the role of trainer.